**Create versus update for memories**

`POST /v1/memory_stores/{memory_store_id}/memories` is the create call for memories in a Claude Managed Agents memory store, a beta feature for keeping agent state across sessions. Its role is limited to adding memories, and it does not overwrite one that already exists. Changing an existing memory takes a different route, `POST /v1/memory_stores/{memory_store_id}/memories/{memory_id}`, which is the update call and addresses the memory by ID. The Python SDK exposes the pair as `client.beta.memory_stores.memories.create()` and `client.beta.memory_stores.memories.update()`.